**Legacy ZDR** marks a workspace that falls under a Legacy Zero Data Retention arrangement, and an existing workspace with that setting can't be switched to Enterprise Frontier Safeguards (EFS, beta) on Claude Platform on AWS. The Claude Console shows the EFS card as **Ineligible** for it. An organization with such an arrangement creates a new workspace instead and selects the **Enterprise Frontier Safeguards** card during creation. Traffic should stay on the existing workspaces until the setup check for the new one is finished.